A data analyst writing his own polling query for TRES Finance guesses at field names from habit. He sorts one way, asks for a download address another way, and gets nothing useful without any obvious complaint.

The tres-report-create skill in the TRES Finance plugin for Claude Code lists three names on the `report` GraphQL query that, according to the skill, fail silently when wrong. The ordering argument is `ordering`, not `orderBy`. The download field is `link`, a presigned S3 URL, not `downloadUrl`. The report-type field is `exportFormat`, not `exportType`. The skill's polling query uses all three correctly:

```graphql
query($name: String, $ordering: String, $limit: Int) {
  report(name: $name, ordering: $ordering, limit: $limit) {
    results { id name status link reportSize exportFormat createdAt }
  }
}
```

Once `status` is `DONE`, `link` holds the download URL.